Is Anthropic still looking at your submission, or has it turned it down? For a Linked billing app on Claude Platform (beta), the OAuth apps page at https://platform.claude.com/customers/oauth-apps answers this the same way for a whole app and for a change to one. An unfinished review appears as **In review**, and a finished review without approval appears as **Not approved**. If the app was never published, the page labels it **Testing**.